A music-education product has Claude write sheet music in a specialised notation format. In the eval report, each score file appears only as a download chip, and the teachers reviewing cases want to see notation next to the transcript.

The full report viewer in the Claude API eval hill-climbing workflow has prebuilt rendering for the attachment kinds `image`, `svg`, `html`, `pdf`, `json` and `text`. Anything else shows as a download chip. When a flow needs something outside that coverage, the viewer itself can be extended in two steps:

1. Edit `ArtifactView` in `report/frontend/atoms.jsx` to handle the new artifact type.
2. Rebuild the viewer with `frontend/scripts/build.sh`.

These frontend sources are not extracted with the claude-api skill, so the developer should not expect to find them among the skill's extracted files. Until the viewer is extended, the score files remain reachable through their download chips.